The Answering Service Care plugin, found in the Claude plugin marketplace on claude.com, handles several tasks according to its listing. Users can check their Answering Service Care messages and set up follow-up To Dos, which is the listing's name for follow-up items. They can also update who is on call and how those people are reached. The company Answering Service Care makes the plugin.